Vaulted credentials, the secrets that Anthropic stores in a vault for Claude Managed Agents (beta), are never placed in the sandbox where the agent's code runs. Anthropic-side proxies attach them once a request has left the sandbox. This boundary is deliberate: sandbox code, including scripts that the agent writes, cannot read the secret even under prompt injection. One gap remains. Responses come back to the sandbox unredacted, so a service that returns the credential, such as an endpoint that echoes request headers, exposes it. Allow only hosts you trust.